`https://claude.ai/code/new` is the address of the new Claude Code session page in the Claude app for iOS and Android. Appending query parameters to it produces a link that arrives with fields already filled in. Five parameters are accepted: `q` (also spelled `prompt`) for the prompt text, `repo` for a GitHub repository, `branch` for a branch of that repository, `mode` for the permission mode, and `model` for the model. Values must be URL-encoded. When the app isn't installed, the link opens in the browser, which ignores `branch`, `mode`, and `model`.

```text
https://claude.ai/code/new?repo=acme/web-gateway&mode=plan
```